`<static_context>` is the XML tag that wraps fixed company and product information in Anthropic's Python example of a Claude customer support agent. Each block is a string constant in `config.py`. The first, `STATIC_GREETINGS_AND_GENERAL`, holds the about text, product list, business hours and customer service number. It is shown here with the about text left out:

```python
STATIC_GREETINGS_AND_GENERAL = """
<static_context>
Acme Insurance offers the following products:
- Car insurance
- Electric car insurance
- Two-wheeler insurance

Business hours: Monday-Friday, 9 AM - 5 PM EST
Customer service number: 1-800-123-4567
</static_context>
"""
```

Car insurance and electric car insurance information get constants of the same form.